Many stray animals reach the shelter with no known age, breed or previous owner. A developer turning intake notes into JSON records wants those fields to be allowed to come back empty, and is trying Claude with OpenAI client code. Marking the age works, but marking the nested owner record triggers a 400 error.

The Claude API's OpenAI SDK compatibility layer accepts the `nullable` keyword in a `response_format` schema (which must be `json_schema` with `strict: true`) only in certain places. It works on strings, numbers, booleans, arrays and enums, so the numeric age and a breed enum are fine. It returns a 400 error on objects, which explains the owner record. It also fails next to `anyOf`, `allOf` or `$ref`, and inside `allOf`. The developer removes `nullable` from the owner object and puts it on that object's string fields instead.